**Filling Claude Code's model picker from your gateway**

An administrator who wants Claude Code's model picker to be populated from the organization's LLM gateway relies on model discovery. For that to work, the gateway serves `GET /v1/models`, and it must do so without a redirect, which discovery counts as a failure. Unlike requirements such as streaming responses or routing model names, this endpoint is optional, and a gateway without it can still be rolled out.